**Q: Our component list probably doesn't match what's shipped anymore. Is it still worth giving to Claude for a pattern audit in Cowork?**

Yes, put it in the working folder, which is the folder Claude Cowork reads from and writes the audit back to. In a pattern consistency audit, Claude searches for existing surfaces that already use a pattern similar to the one you're planning. With your reference list in the folder, for example a file like `component-inventory.md`, Claude starts from that list and then checks the live product for what has drifted from it. The list is a starting point for the search, and the live product check follows.